**How to move an Amazon Bedrock application to Claude Opus 5.6**

These steps apply to code that reaches Claude through Amazon Bedrock.

1. **Identify the endpoint that you call.** Bedrock applications may use `bedrock-runtime` or `bedrock-mantle`. The first provides the `InvokeModel` and `Converse` APIs.
2. **On `bedrock-runtime`, set the new model ID:**

```text
global.anthropic.claude-opus-5-6
```

3. **On `bedrock-mantle`, look at the endpoint's supported models.** When Claude Opus 5.6 does not appear among them, send your requests to `bedrock-runtime` instead.
4. **Confirm feature support before any endpoint change.** List the features that your application relies on, token counting for example, and check that each one is supported where you are going.
5. **Review the prefix.** The word `global` at the front of the ID permits AWS to route requests worldwide. Requests stay within a single geography only when the ID uses that geography's prefix. Find out which prefixes Claude Opus 5.6 takes before you switch, since the one in your current configuration might not be accepted.
6. **Check anything that sits between your code and Bedrock.** Some frameworks and gateways adjust requests according to the model ID. If yours does, make sure that the release you run recognizes Claude Opus 5.6. A release that doesn't might refuse the ID, or it might add settings that Claude Opus 5.6 rejects.